The four-tier risk model is a framework that Michael Carpenter, Director of Product at Twilio, defined for the Feature Factory, the self-learning development system he built with Claude Code. Tier one is fully autonomous and covers read-only queries like logs and status checks. Tier two is controlled with guardrails, for example sending a rate-limited test SMS. Tier three requires human approval: deploying code, configuring webhooks, purchasing numbers. Tier four is never autonomous: deleting resources, force-pushing, skipping hooks.